"Eight trends defining how software gets built in 2026," published by Anthropic on January 21, 2026, made an argument about the role of engineers as teams adopt AI coding agents. In the article's words, "The organizations pulling ahead aren't removing engineers from the loop, they're making engineer expertise count where it matters most." The piece introduced Anthropic's 2026 Agentic Coding Trends Report.